**Writing the README for a small Python helper around Claude uploads. Is "files are guaranteed to be deleted after N seconds" a fair description of the expiry option?**

That wording promises too much. In the Claude Files API, `expires_in_seconds` sets when a file expires, and expiry is not a guaranteed-deletion control.

Your README can accurately say that the value is a whole number of seconds from 3,600 to 7,776,000, counted from the upload, that it can't be changed later, and that a message referencing the file after expiry fails. A sentence such as "the file expires N seconds after upload and can no longer be used in messages" stays within those facts.

Before you or your users rely on expiry for data handling, read "File expiration" at `https://platform.claude.com/docs/en/build-with-claude/files.md`.